An MCP Inspector CLI command that names its server through a positional target, `--server-url`, `--server`, `--config` or `--catalog` cannot also connect from a Server Card (a remote server's JSON self-description). The remote in the card stands in for the URL or positional target. Methods that never connect, namely `servers/*` and `server-card/check`, rule it out as well. In the hosting check below, the card URL is the method's target, and the flag that stays off the line is `--server-card`.

```bash
mcp-inspector --cli --method server-card/check https://example.com/mcp/server-card
```